A drone-mapping company offers customers a "quick" tier and a "thorough" tier for automated code fixes, each mapped to a different effort level on Claude Platform. Its engineer can rework only one pipeline this sprint to stop paying full price for repeated context.

Prompt caching bills repeated prompt text as cache reads, and its payoff rose with effort in Anthropic's SWE-bench Pro measurements on 478 problems. The factor below is uncached cost divided by metered cost.

| Model | Effort | Factor |
| --- | --- | --- |
| Claude Opus 5.5 | `low` | 2.4 |
| Claude Opus 5.5 | `high` | 3.8 |
| Claude Opus 5.5 | `xhigh` (one run) | 5.4 |
| Claude Sonnet 5.5 | `medium` | 2.4 |
| Claude Sonnet 5.5 | `high` | 3.1 |

The Claude Sonnet 5.5 rows assume cache reads at $0.10 USD per million tokens. Per dollar spent, the thorough tier gains more, so it is the pipeline to cache first, with the quick tier following.